Setting up Tailwind CSS, fetching data, writing API routes, upgrading the SDK, distributing a dev client, working with DOM components and building CI/CD workflows are all listed as topics of a single Claude marketplace plugin. The same listing adds deployment to the App Store and Play Store, plus UI work using Expo Router, SwiftUI and Jetpack Compose components. The plugin that claims this coverage is Expo.